Joining a Zoom webinar from a mobile app looks different on the two platforms, as the Meeting SDK webinars reference in the Zoom plugin for Claude shows. An Android app uses the same join API as for meetings, placing the webinar ID in `meetingNo`:

```kotlin
val joinParams = JoinMeetingParams().apply {
    meetingNo = webinarId
    displayName = "Attendee"
    password = webinarPassword
}

meetingService.joinMeetingWithParams(context, joinParams, JoinMeetingOptions())
```

An iOS app sets `webinarNumber`, `userName`, `userEmail`, `webinarPassword` and, for a registered user, `webinarToken`. Those fields belong to a `ZoomSDKJoinWebinarParam`, which goes to `meetingService.joinWebinar(with:)`.